**Q: Flags for `sra_geo_fetch.py download`? Defaults too.**

A: The `download` command of `sra_geo_fetch.py`, which fetches a GEO study's FASTQ files in the nextflow-development skill of Anthropic's bio-research plugin, has five options:

- `-o, --output` sets the output directory and is required.
- `-i, --interactive` lets you select the sample group to download interactively.
- `-s, --subset` filters by data type, for example "RNA-Seq:PAIRED".
- `-p, --parallel` sets the number of parallel downloads, and its default is 4.
- `-t, --timeout` sets the download timeout in seconds, and its default is 600.

A command that supplies only a GEO ID and `-o` therefore runs four downloads in parallel with a 600-second timeout.